Trial conversions dropped last week, and a product manager wants an explanation she can check. She has been burned before by an analysis that missed an outage.

Claude Tag is Claude working in a Slack channel. Anthropic's Claude Tag guide for startups (November 13, 2026) offers a starter instruction for self-serve data channels, a message beginning "@Claude remember for this channel:". It tells Claude to "Check recent incidents, releases, and Slack discussions before explaining a change." It ends with these lines:

```
For anything important, share your plan or SQL before you run it. Separate what you verified from what you assumed, and list any open data quality warnings at the end of your answer. If someone finds a mistake, draft a fix for a data team member to review. If a question comes up twice, suggest scheduling it.
```

Under that wording, she is meant to see the approach before an important query runs, and corrections pass through a data team member's review.